**Steadybit in the Claude Marketplace**

Steadybit is one of the plugins listed in the Claude marketplace, where its page is found at claude.com/marketplace/plugins/steadybit and carries an "Add to Claude" link. The listing sums up the plugin in one sentence: "Explore your systems, assess service reliability, design and run chaos experiments, and explain experiment runs in Steadybit." That sentence names four kinds of work. Two of them concern understanding what a user already has, namely looking through their systems and judging how reliable their services are. The other two concern chaos experiments: designing and running them, and then explaining the resulting experiment runs.

Under the heading "What's included", the listing shows two components. One is named get-started, and the other shares the plugin's name, steadybit.

The get-started component deals with a user's first contact with the product. According to the listing, it is meant for the moment right after a user connects Steadybit. It also applies when a user asks to set up Steadybit, to try it or to get started with it, and when a user asks what they can do with it. In those situations the component finds out where the user stands. The second component, steadybit, is the one whose description repeats the four kinds of work named in the listing's summary sentence.